**Questions and answers about the executive-briefing skill**

*What does the skill do, and where is it kept?*
It reshapes research findings into executive-ready briefings. The file is `research-agent/.claude/skills/executive-briefing/SKILL.md` in anthropics/claude-agent-sdk-demos, a public GitHub repository from Anthropic.

*Which words does its description say will activate it?*
According to the description at the top of the file, activation is automatic when the user mentions any of six terms: "executive", "briefing", "C-suite", "board", "leadership" or "presentation".

*Does the skill list other trigger phrases?*
Yes. Under the heading Activation Triggers, it says it activates when the conversation mentions "executive summary" or "executive briefing"; "C-suite", "board presentation" or "leadership team"; "stakeholder update" or "management report"; or "one-pager" or "key takeaways". The last four phrases contain none of the six terms from the description, while "C-suite" appears in both lists.

*What should a briefing open with?*
The conclusion. The skill follows the BLUF principle, which stands for Bottom Line Up Front, and explains it this way: "Executives are busy - lead with what matters."

*The briefing is only one page. Where does the detail go?*
The skill tells Claude to create a separate appendix file for detailed information. Five kinds of content belong there: full methodology, complete data tables, source documentation, technical details and extended analysis. A reader who wants to check how the research was done, or to see the tables in full, would turn to that file.